"Copy to project" and "Download files" are the two export options in Claude Desktop for Dispatch, the retired Claude Cowork beta that let people message Claude from a phone. They differ in where the data goes and in who can use them, but they preserve the same three things: the user's Dispatch memory, the chat history, and a list of scheduled tasks.